Rounding 1,013.3706196517716 to 1,013.37 was a step the agent had to do by hand in the mortgage task of the Claude Cookbook's "Tool evaluation" sample report (September 2025, agent model set to `claude-sonnet-4-6`). Attempts with `round()`, `int()` and `math.floor()` all failed first. None of these is available in the recipe's example `calculator` tool, which also lacks the other functions of Python's `math` module. The manually rounded answer still matched the expected `1013.37`.